**Sentry project event endpoints**

`GET /api/0/projects/{org}/{project}/events/` returns the raw event stream of one Sentry project and accepts the parameter `full=true`. Adding an event's 32-hex-character ID to the path narrows the response to that single event with its full payload: `entries[]` (exception, breadcrumbs, request, threads), `tags`, `contexts` and `sdk`. Both endpoints are documented in the API reference of the sentry-api skill in Anthropic's claude-tag-plugins repository. In these paths, `{org}` and `{project}` are slugs.

```
GET /api/0/projects/{org}/{project}/events/?full=true
GET /api/0/projects/{org}/{project}/events/{event_id}/
```